**What exactly can `client.beta.sessions.update` do to a budget in Claude Managed Agents (TypeScript)?**

Two things: change an existing budget or remove it. It can't add one. In the Managed Agents beta, `budget` is an optional, create-only field that puts a hard cap on a session's list-priced spend, so a session created without it stays without it for good. If you might want a cap, include it when you call `client.beta.sessions.create`, then adjust the amount later as needed:

```json
"budget": {
  "type": "limit",
  "max_list_cost": { "amount": "2500", "currency": "USD" }
}
```

The `amount` is in cents, so this one caps the session at $25.00.